Some messages in a remote session cannot have their content delivered at all, for instance when the content is beyond size bounds. A parser for Claude Enterprise Compliance API transcripts should handle that case along with the normal one, where a `user` or `assistant` message, with its `id` and `created_at`, holds `text`, `tool_use`, and `tool_result` blocks in `content`. The API marks the undeliverable case by setting `content_unavailable` to `true` on the message.